**Q: Do subagent conversations end up in my session store too? Under what key?**

They do. The Claude Agent SDK identifies each transcript in a `SessionStore`, the adapter that mirrors sessions to your own backend, with a `SessionKey`. In TypeScript that key looks like this:

```typescript
type SessionKey = {
  projectKey: string;
  sessionId: string;
  subpath?: string;
};
```

Python uses `project_key`, `session_id`, and an optional `subpath`. Subagent transcripts are mirrored with the optional field set to `subpath: "subagents/agent-<id>"`, where `<id>` stands for the subagent's ID. An adapter should therefore include `subpath` when it decides where to write entries, so that each subagent's transcript stays addressable under its own key.